**Briefing: how Claude Ship is billed**

*For whoever manages spending on an organization that uses Claude Ship, Anthropic's pull request product for GitHub. The terms below are those Anthropic stated at the beta launch on November 23, 2026.*

**The billing basis.** Claude Ship's agents are billed on tokens through usage credits. That charge is separate from the usage included in the organization's plan.

**Turning off usage credits is not an off switch.** An agent that is on keeps running when usage credits are turned off.

**PR Steward starts without its own cap.** PR Steward is the agent that works on failing checks, merge conflicts and review feedback. Until the organization sets a spend limit for it, it has none of its own.

**Reviews can be billed where Code Review is off.** Claude Approvals is the agent that applies an approval policy the team keeps as a file in the repository. Such a policy can start billed reviews even in places where Code Review has been turned off, so the Code Review setting alone does not show where review charges can arise.

**The `/ship` command is counted differently.** Claude Code has a `/ship` command, announced the same day as rolling out, in which Claude opens and reviews a pull request from the user's session. Running it counts as regular Claude Code usage, unlike the agents' token billing through usage credits.